**Restoring a backup: what it reverses in Claude Managed Agents**

Restoring a database backup on a self-hosted Claude Managed Agents server reverses four kinds of action if they happened after the backup was taken: pauses, forced stops, archives, and deletes. Each one has to be repeated by hand, and sandboxes must stay down until that work is finished. The person who runs the procedure needs an administrator's credential and a terminal, prepared the same way as for pausing an agent.